The PowerPoint deck that Claude creates in Claude Academy's "Visualize program data" example uses a different chart type for each measure. Program satisfaction rankings appear as a horizontal bar chart, quarterly participation trends as a line chart, and knowledge gains by program as a clustered column chart. Around those charts, the deck includes an overview with key metrics, a top performers showcase with detailed metrics, and a slide of key insights and recommendations.